An MCP task in Claude Code is a tool call that an MCP server runs as a task. Claude Code sends such a call to the background immediately, and Claude goes on with its other work. Once the job ends, the result is returned to Claude. Anthropic announced this behavior as a public beta on Nov 6, 2026.